**After I disabled body injection on my vault credential, the service started rejecting every call. Did I break something?**

The service probably expects its key in the request body. With body injection off, Claude Managed Agents (beta) leaves the placeholder in the body, the service receives that placeholder, and it rejects the request. Confirm that a service reads its key from a header before you restrict the credential.

For services that do, set `injection_location`, which controls where the real secret is swapped in, to this:

```json
{"header": true, "body": false}
```

Always send both fields. A create request that omits the object enables header and body injection together, and an update changes only the fields it includes, so `body` stays as it was unless you name it.